Rates are handled differently from other numbers in the figures block, the table of computed values that Claude for Manufacturing skills emit. The block identifies a rate's origin, either an `MFG_*` variable or the plant profile, but the amount itself is shown only when the audience rule permits it. Anthropic's computed-figures rule for the plugin does not alter this treatment and defers on rates to a separate plugin file, `secret-config.md`.